Building and pushing the gateway image is left to the user in the Terraform example for Claude Gateway on Cloud Run (anthropics/claude-code), even though Terraform does create the Artifact Registry repo. This is the reason for its two-pass apply. Following `terraform init`, a targeted run of `terraform apply -target=google_artifact_registry_repository.repo` creates just the repo and shows a `-target` warning that is expected. The user builds and pushes the image next, and a plain `terraform apply` then completes the deployment.